When Claude in Claude Desktop needs to attach a file to a Gmail message or save a file to Google Drive, an existing managed configuration setting is what lets it. The release of 2026-12-29, v20.10192.0, brought both actions under that setting. An administrator who wants to allow them sets `mcpFileUploadsEnabled` to `true` in the organization's configuration.